**Checklist: moving multi-turn Claude requests with thinking blocks into Message Batches**

Use this list when conversations that already contain thinking blocks, from a model with preserved thinking such as `claude-sonnet-5-6` or `claude-haiku-5-5`, are about to be submitted as Message Batches items. The concern is the prefix check: a thinking block is invalid if something before it changed after Claude produced it, or if a thinking block between others was left out or moved.

1. **Move the setting to the right level.** In a Messages request, `block_binding` sits under `thinking` and is sent with the beta header `anthropic-beta: thinking-binding-controls-2026-08-01`. In a batch, it belongs to each item, inside `params.thinking`. This fragment shows only that part of an item:

```json
{
  "params": {
    "thinking": {
      "type": "adaptive",
      "block_binding": {
        "prefix_mismatch_behavior": "error"
      }
    }
  }
}
```

2. **Know what omitting it does.** With no `prefix_mismatch_behavior`, the API removes blocks that fail the check instead of rejecting the item. On some models it can let those blocks through instead.

3. **Revisit alerts tied to the 400 error.** An alert that watches for "The block is bound to a different conversation" stays quiet for unset items, because they never get that error.

4. **Decide whether a mismatch should fail the item.** With `"error"`, as in the fragment above, a failed prefix check makes the item resolve as `errored`.

5. **Read quiet results carefully.** An unset item that avoided the error may still have carried invalid thinking blocks. If you want edits to conversation history to surface as failed items, `"error"` is the value that produces them.